**Signed in to Claude Desktop fine with my government work account, but there are no models to choose from. Is the app broken?**

An empty list after a successful sign-in is something to raise with your organization. In Claude Desktop connected to Claude for Government, the model picker, the control where you choose which Claude model to use, lists the models your organization gives you.

When you can sign in but the model picker shows nothing, ask your organization's owner to check your access. Tell them that sign-in with your work account succeeded and that the picker is empty, so they know which situation you are in.